**My ingest step discards attestation events with values it doesn't recognize. Any harm?**

*We validate `action` against a fixed enum to keep the index tidy. It's standard practice for us.*

Yes, that can hide events you want to see. New values can appear in Security posture activities from the Claude Compliance API Activity Feed, so don't drop an activity because its `control`, `action`, or `status` value is one that your rules don't list. The `action` field shows the risk clearly: a new `action` value can record an acceptance, meaning someone accepted the risk of not meeting a security control. If your pipeline throws that activity away before your security information and event management (SIEM) system stores it, the accepted-risk rule has nothing to fire on. Store such activities along with the rest.